How does an application know that a conversation held by the Claude Messages API has expired? It tries the next turn and looks at the result, with no clock or countdown involved. A continue request that fails with `thread_not_found` means the full conversation must be resent in a new create request, a step called replay. This try-then-replay pattern is the way to handle expiry with the beta message threads feature.